A school principal has a thirty-slide presentation for the parents' evening. Most of it is fine, but one slide is a wall of text and the middle part jumps around. Rebuilding the whole deck to repair two spots would be a waste of time.

With Claude for PowerPoint, an add-in available on Pro, Max, Team and Enterprise plans, she can make pinpoint edits and leave the rest alone. She selects the crowded slide and tells Claude what to change: "Simplify the text on this slide." For the muddled middle, a request can cover a range, such as "Restructure the storyline across slides 4 to 7." She could also ask, "Add a chart showing the quarterly trend." Claude makes the edits while preserving the formatting and the surrounding context, with no need to regenerate the entire deck.